Jumping between different parts of an implementation makes a feature seem more complex than its logic suggests. Developers meet this when connecting Claude on Amazon Bedrock to external data: the pieces run as JSON schema, ToolUse part, tool function and ToolResult part, but the writing often begins with the tool function and reaches the schema afterward. The disconnect between execution order and build order is why tool use initially seems complex. Knowing which step of the logical flow each component serves helps a developer keep track of the piece being built.